**How does Claude know what arguments my Python function takes?**

Through a JSON schema that accompanies the function. In Claude Academy's "Claude with Amazon Bedrock" course, every function offered to Claude as a tool has a matching schema that defines the parameters it expects and the type of each one. The course's project pairs them by name: `get_current_datetime` has `get_current_datetime_schema`, `add_duration_to_datetime` has `add_duration_to_datetime_schema`, and `set_reminder` has `set_reminder_schema`.

The schemas are the items you list in the `tools` array passed to the course's `chat` function. The functions themselves stay in your Python code, where a routing function named `run_tool` calls them by tool name.